**Plumbing-only session use in MCP servers**

Deleting a single constructor option is the whole migration for MCP servers that configure a session ID in transport setup and never read it; that option is `sessionIdGenerator`, found this way in 2.8% of surveyed repos. A further 3.5% routed requests with TypeScript SDK boilerplate of the form `Map<sessionId, Transport>`, which disappears with a sessionless SDK transport. Both shares came from a random sample of 1000 open source repos reported in SEP-2567, the Model Context Protocol proposal created 2026-03-11 that removes sessions.